`agent_id` carries the agent's ID in the API inside each agent identity token, the JWT that a self-hosted Claude Managed Agents server signs for MCP calls. An MCP server or gateway should build each agent's access rules on this claim. A valid token with the right audience doesn't settle access, because the author of any agent can ask for a token for that audience. Subagents need rules written for their own IDs.